Literal infringement comes first when a utility patent is triaged against an accused product; the doctrine of equivalents is only flagged, as are induced, contributory and divided infringement. The analysis rests on a technical description of the accused product, process or method, a list of the patents at issue, and one claim chart per independent claim that lines up each claim element with the product. This ordering is the utility patent workflow that Anthropic's ip-legal plugin (claude-for-legal repository) gives Claude in its infringement-triage skill.